**Two of our teams each run self-hosted Claude Managed Agents. One sends model calls to the Claude API and the other to Amazon Bedrock. Should their servers hold the same kind of secret for that?**

The kind can differ, because it follows the destination of the model calls. The secret in question is the inference credential, which the server holds to authenticate its model calls to the inference provider. It can be, for example, a Claude API key, your cloud provider's credential, or the token that your model gateway accepts. A Claude API key fits the team that uses the Claude API, the default provider, and the cloud provider's credential fits the team on Amazon Bedrock. In both deployments, applications and workers don't need the inference credential.